An orchestra is digitizing its sheet-music archive, hundreds of scanned parts at a time. The librarian tuned two worker agents, one for reading title pages and one for matching parts to scores, and wants every large job done by those two alone.

Claude Managed Agents (beta) supports this on the `multiagent_20261001` type with dynamic workflows, runs suited to work with many pieces. By default the coordinator, the lead agent, can delegate to agents it defines itself, so limiting it to the prepared workers with workflows on takes three settings:

1. `subagents.inline_agents` set to `{"type": "disabled"}`.
2. `inline_agents` under `workflows` also set to `{"type": "disabled"}`.
3. Both workers listed in `workflows.predefined_agents`.

The first setting alone is not enough while workflows are on. The developer should avoid `subagents: {"type": "disabled"}`, which turns the roster of prepared agents off too, and should add a system-prompt line saying when to start a run.